**Allowed `Bash(npm run build)` in Claude Code, but it doesn't cover `npm run build --watch`. Bug?**

That's the intended behavior. A Claude Code Bash permission rule without a `*` matches one exact command, so `Bash(npm run build)` matches `npm run build` and nothing longer.

To cover a family of commands with one rule, use the `*` wildcard. It matches any text, spaces included, and it can sit at the start, in the middle, or at the end of the rule. For instance, `Bash(npm run *)` matches `npm run build` and `npm run test --watch`, and it would take in your `--watch` variant too, while `npm install` stays unmatched. In allow rules, keep the `*` after the subcommand so the fixed words limit what gets approved.